**Two teams, two different answers about what is fixed**

At a weekly meeting, a program manager at a travel booking company hears the security lead say twelve issues are open while the development lead says most are done. She wants both groups reading from one record.

Checkmarx One provides that unified view within the Checkmarx application security platform. It tracks status across three stages: the findings themselves, their triage (the ranking of findings by risk), and their remediation (the work of fixing them).

Those stages match the platform's other components. Checkmarx Fusion SAST does detection, Triage Assist does prioritization, and Remediation Assist prepares fixes for review. Since the status of all three is kept in Checkmarx One, Checkmarx's Claude Marketplace listing says security and development teams are always looking at the same picture. The manager can point both leads to it when they report progress.